**What became available on June 20, 2024**

June 20, 2024 brought two things on the same day, one a model and the other a feature. The model was Claude 3.5 Sonnet, and the feature was Artifacts. A test question in the Claude Cookbook's retrieval augmented generation (RAG) guide, published July 2, 2024, concerned this date, and its answer tied both of them to it.